A solo IP attorney gets a call from a client about a counterfeit listing. He expects the first review to turn into a demand letter and then a reply from the other side, and he does not want those documents scattered across folders.

The infringement-triage skill in the ip-legal plugin of Anthropic's claude-for-legal repository anticipates this sequence. It notes that infringement triages often lead into cease-and-desist drafting or takedown routing. For that reason it says to open a matter, the plugin's workspace for a single dispute, if two conditions hold: no matter is currently active, and the practice is private.

His practice is private and he has no matter open, so the instruction applies. The triage, the cease-and-desist letter and any downstream response then sit together in one workspace.